**Q: My MCP proposal says `draft`. Does that just mean I haven't finished writing it? And how is `in-review` different?**

A: No. For a Model Context Protocol Specification Enhancement Proposal (SEP), `draft` is a formal status. It means that the SEP has a sponsor, its pull request is ready for review, and informal review is happening in PR comments. An unsponsored proposal is only a draft pull request on GitHub: it is not yet in the SEP process, and its `Status` header stays unset.

`in-review` comes next. It means the SEP is in the SEP review queue or on the Core Maintainer agenda for formal review. Both values are set by the sponsor, the person who acts for the working group or Core Maintainers backing your SEP.